Clearing or dropping a thinking block on the Claude API invalidates the message cache from that block onward. The cached tools and system prompt are not affected. The reach of the miss depends on where the block sat in the conversation. Interleaved thinking places blocks between tool calls, so with it a strip or a drop can invalidate more of the prompt cache.